Structured outputs hold stable status on the Claude API and on three Amazon-related platforms: Claude Platform on AWS, Amazon Bedrock and Amazon Bedrock (bedrock-runtime). The feature makes Claude's response follow a JSON schema that the developer includes in the request, which is useful for turning unstructured text such as an invoice into fields that code can read. It requires a supported model, for example `claude-opus-5-6`.